"Your timetable is being generated," Claude tells a school administrator, and the scheduling program exits because the response contained no tool call. The solver finishes later, and nobody ever sees the timetable.

With async tools on the Messages API, Claude ending its turn while a call is marked `"running"` is normal and doesn't end the work. The Python loop should store the response, wait for a call to finish, send the late results in a new request, and exit only if none arrive:

```python
MAX_IDLE_SECONDS = 1800

if not calls:  # no tool_use blocks
    add_response(response.content)  # store it in messages
    late_results = take_finished(MAX_IDLE_SECONDS)  # wait, return final results
    if not late_results:
        return
    add_results(late_results)  # put them in a user message
    continue
```

The three helpers are the application's own functions. Anthropic's example uses 1800 seconds as the idle limit. Set yours longer than your slowest tool takes.